Friday's quiz pack never appeared on an online course platform, and the agent that writes it had been edited that week. The developer needs three answers: which time slot was involved, which agent version was used, and why it failed.

Claude Managed Agents (beta, `managed-agents-2026-04-01`) puts all three in the deployment run, the record written for each trigger attempt of a scheduled deployment:

```json
{
  "type": "deployment_run",
  "id": "drun_01abc124",
  "deployment_id": "depl_01xyz",
  "trigger_context": { "type": "schedule", "scheduled_at": "2026-05-09T00:00:00Z" },
  "session_id": null,
  "error": { "type": "environment_archived_error", "message": "environment `env_01abc` is archived" },
  "agent": { "type": "agent", "id": "agent_01ghi789", "version": 3 },
  "created_at": "2026-05-09T00:00:01Z"
}
```

`trigger_context` shows what set off the run and the scheduled time, `agent` gives the agent's ID and version, and `deployment_id` and `created_at` place the record. Here `error.type` is `environment_archived_error`, which means the run was rejected because its environment is archived.